A lecturer records short explainer videos and has heard from students who watch on the bus with the sound off. She also wants a written version with times marked, so she can point students to a specific minute. The VideoDB connector for Claude does three related things here. It transcribes speech into timestamped text, where each passage is tied to its place in the video. It retrieves transcripts. And it adds burned-in subtitles, meaning captions drawn into the picture itself. The lecturer can share an explainer and ask Claude to transcribe it and add captions, which gives her a timed transcript to quote from and a version whose words are visible on screen.